Monitoring an organization's Security posture from a SIEM (security information and event management) system does not require designing every alert from scratch. Enable the Compliance API, then send the activities recorded by its Activity Feed to the SIEM so that they are stored there. With that data in place, you can alert on events such as an accepted risk or an attestation edited by an unexpected person, beginning from the sample detection rules that Anthropic provides for Security posture.